**The testing trap**

The testing trap is the habit of writing a Claude prompt, trying it once or a couple of times with one's own inputs, and concluding that it looks good enough. It is a natural habit that engineers commonly fall into. The flaw is that no developer can predict all the ways users will interact with a prompt, so one that seems perfect in limited testing might fail completely under real-world usage patterns.